# How to give Claude Code cloud sessions your personal preferences

Your `~/.claude/CLAUDE.md` lives on your own machine, so Claude Code cloud sessions don't get it. When a preference is yours alone and doesn't belong in a shared repository, you can recreate the file inside the session with a setup script, which is a script that a cloud environment runs before Claude starts working. These steps apply to Anthropic-hosted environments. Cloud sessions are available on Pro, Max, Ultra and Team plans, and for Enterprise users with a seat that includes Claude Code.

1. Pick one of your own environments. Don't put the script on a shared environment.
2. Add a setup script that writes `~/.claude/CLAUDE.md`. This one sets a commit-message preference:

```bash
#!/bin/bash
mkdir -p ~/.claude
cat > ~/.claude/CLAUDE.md <<'EOF'
Use conventional commit messages.
EOF
```

3. Start your next cloud session. Claude Code loads the file as user instructions.
4. Run `/context` and look under **Memory files**. The entry to find is `/root/.claude/CLAUDE.md`.

Keep secrets out of the script, since anyone who uses the environment can read it.

Other user-level configuration takes a different path. The folders `~/.claude/skills/`, `~/.claude/agents/` and `~/.claude/commands/` also stay on your machine, and the fix for them is to commit their contents to the repo's `.claude/` directory. For skills, enabling them on claude.ai works as well, because cloud sessions load those automatically. Plugins switched on only through user-scoped `enabledPlugins` in `~/.claude/settings.json` don't carry over either.